**Q: I went looking for a cost total and a time-saved estimate in my Claude Code Receipts report and found neither. Were they left out on purpose?**

A: Yes, the omission is deliberate. The report from the Receipts plugin gives no dollar figures, no "hours saved", and no breakdown of spend by activity. The plugin's README gives the reasoning: "Each of those would be a guess dressed up as a measurement, and one bad number discredits the rest of the page." What stays in the report, such as files and lines touched, commits and PRs opened, is meant to survive someone pushing back on it.